**Who decides what an MCP resource address means**

Interpreting a resource address is the server's job in the Model Context Protocol (MCP). The 2026-07-28 schema does not limit read requests to a particular protocol, so an address such as `file:///project/src/main.rs` is just one option and any other protocol is allowed. The client passes the string along when it asks to read a resource, and the server determines how to treat it. That string is the `uri` parameter of the `resources/read` request.